**Which filter to use when listing Claude API rate limits**

`GET /v1/organizations/rate_limits` reports Messages API rate limits by rate-limit group. Every entry stands for one group, which is a model family or an API-surface category, and bundles that group's limiter values. Two optional query parameters, `model` and `group_type`, narrow the list. The question you are asking decides which to send.

**You know a model's name and want its limits.** Send `model`, with either the full name or an alias. The answer is the one entry that contains that model. Because limits are reported per group, the entry describes the family the model belongs to. Handle a 404 as well, which is returned when the model is not found or when your organization has no rate limits for it.

**You want all model families side by side.** Send `group_type=model_group`.

**You care about one API surface.** Send the matching `group_type`:

- For the Message Batches API, use `batch`.
- For the Files API, use `files`.
- For the Skills API, use `skills`.
- For the Token Count API, use `token_count`.
- For the web search tool of the Messages API, use `web_search`.

**You want the complete picture.** Send neither parameter, then sort the entries by their `group.type` field, which uses the same six values that `group_type` accepts.

As an illustration, a team that is checking its allowance for the Message Batches API asks for the category, not for a model:

```bash
curl "https://api.anthropic.com/v1/organizations/rate_limits?group_type=batch" \
    -H "Authorization: Bearer $ANTHROPIC_API_KEY"
```